**PHP developer here. The Python folks clear a Managed Agents agent's system prompt with `None`. What's my equivalent?**

In the PHP SDK, the nulls go through extra body parameters inside `requestOptions` on the agent update. For Claude Managed Agents (beta), this argument clears both the system prompt and the description:

```php
requestOptions: ['extraBodyParams' => ['system' => null, 'description' => null]]
```

This one clears the agent's tools:

```php
requestOptions: ['extraBodyParams' => ['tools' => null]]
```

List only the fields you want emptied, since fields omitted from an update are preserved. An empty array also clears an array field such as `tools`. The technique doesn't apply to `name` or `model`: every agent needs both, so they can be replaced but not cleared.